An architecture studio's IT lead is scripting how project documents get sent to Claude Platform, looked up later and cleared away when a project ends. He wants one list of the calls involved.

The Claude API beta has five file endpoints, all under `/v1/files`:

```
POST   /v1/files                    Upload File
GET    /v1/files                    List Files
GET    /v1/files/{file_id}          Get File Metadata
GET    /v1/files/{file_id}/content  Download File
DELETE /v1/files/{file_id}          Delete File
```

Uploading and listing share the bare collection path and differ only in method. The other three name one file by its `file_id`. The pair that is easiest to confuse is the two GET requests on a single file: without a suffix, the request returns the file's metadata, and with `/content` appended, it downloads the file. His cleanup step sends DELETE to the same path that the metadata request uses.